**Design rationale: replacing a hand-kept model table with Models API fields**

A chat product on the Claude API kept a static table of model IDs, families, and feature switches, edited by hand at every launch. Three Models API additions in October 2026 let the team derive most columns from `GET /v1/models`, with `GET /v1/models/{model_id}` for refreshing a single row.

| Column in the old table | Field that replaces it | Added |
|---|---|---|
| Family | `line` | October 1, 2026 |
| "Thinking off" switch | `capabilities.thinking.types.disabled` | October 5, 2026 |
| Web search and code execution switches | `capabilities.server_tools` | October 6, 2026 |

*Family.* The old code cut the family name out of the ID with a regular expression. The `line` field removed that need: Claude Opus 4.5 and Claude Opus 4.6 each returned `opus`. Since `line` was `null` for a model belonging to no line, the menu has an "Other" heading for those rows.

*Thinking.* The switch sends `thinking: {type: "disabled"}`, which turns thinking off. The interface shows it only when `capabilities.thinking.types.disabled` reports that the model accepts that setting.

*Code execution.* The team rejected an early draft that wired this switch to `capabilities.code_execution`. That top-level field answered a different question, namely whether code can call the request's other tools. The switch adds the code execution tool to a request, so it depends on `capabilities.server_tools.code_execution`, which reported whether a model accepts that tool. Both values are stored, under the column names "accepts code execution tool" and "code can call other tools".